**The `admin:` block and `/v1/organizations/spend_limits`**

The `admin:` block in `gateway.yaml` turns on spend limits for a Claude apps gateway. After the block is added, the gateway must be restarted. It then serves an admin API at `/v1/organizations/spend_limits` and enforces caps live on inference requests. A `POST` to that endpoint carrying `{scope, amount, period}` creates a cap or updates an existing one:

```json
{"scope": {"type": "organization"}, "amount": "50000", "period": "monthly"}
```

The `amount` is in USD cents, so this body sets $500 per month.